Inner TLS, in an MCP tunnel on Claude Platform (research preview), is the TLS carried inside the plain WebSocket stream that the tunnel's proxy listens on. It uses the server certificate, which the operator generates personally when provisioning Anthropic's Helm chart manually. That certificate's subject alternative name (SAN) must include `*.<tunnel-domain>`, as in this line from the OpenSSL extension file:

```
subjectAltName = DNS:${TUNNEL_DOMAIN},DNS:*.${TUNNEL_DOMAIN}
```